# Spec sheet: Message Threads (beta)

| Item | Value |
| --- | --- |
| API | Messages API, `POST /v1/messages` |
| Request field | `thread` |
| Beta header | `message-threads-2026-08-12`, on every request of a thread |
| Purpose | The server keeps a conversation briefly so that later requests send only new messages |
| Storage | In memory, encrypted under a server-managed key, never written to durable storage |
| Deletion | No more than 1 hour after the thread's last use |
| ZDR (zero data retention) | Not eligible |
| Files | Held by reference |

**Notes on data handling.** Although a thread is not ZDR eligible, using one does not affect your use of other features that are ZDR eligible. Because files are referenced by the thread, every file that appears in the conversation must stay available.

**Organization settings.** Threads don't support organizations with HIPAA readiness enabled. Organizations with Inference hooks enabled are unsupported too.

**Feature compatibility.**

| Feature | Works on a thread? |
| --- | --- |
| Message Batches | No |
| Token counting | No; count the full conversation with `system` and `tools` instead |
| Context editing: `clear_thinking_20251015` with `keep: "all"` | Yes |
| Any other context editing | No |
| Compaction | No |

An application that needs a token figure for a threaded conversation gets it from its own copy of the history, since no API lists or reads a thread.